Prompt-based steering of thinking works at two points in a Claude API exchange: before Claude responds, and between tool calls. Thinking at the second point is called interleaved thinking. A prompt can direct it toward the results that tools return, as in this example:

```text
After receiving tool results, carefully reflect on their quality and determine optimal
next steps before proceeding. Use your thinking to plan and iterate based on this new
information, and then take the best next action.
```

The prompt works alongside adaptive thinking, supported on Claude 4.6 and later models and Claude Mythos Preview.